The HTTP wrapper in a wine-pairing app's codebase refuses to send any Claude Platform on AWS request unless a workspace ID is configured. That becomes awkward when a developer writes a cleanup tool that must first list all workspaces and then archive the old ones.

The wrapper's rule is too broad. Inference and resource requests target a workspace and pass its ID in the `anthropic-workspace-id` header. The Admin API workspace endpoints don't require that header. Create and list act on the organization, so no particular workspace is involved. Get, update, and archive do concern one workspace, and they take its ID, such as `wrkspc_01AbCdEf23GhIj`, in the URL path.

She makes the header optional in the wrapper for these endpoints. The tool lists workspaces without it, then puts each old workspace's ID in the path of the archive call.